**How to produce the short Operations page**

These steps describe what the morning-plant-pulse skill in the Claude for Manufacturing plugin has Claude do when it reaches step 3.4, where the short Operations page instructions are loaded.

**1. Run the renderer.** The script `scripts/render_short.py` builds the page from what the compute engine output in the same run. Claude's job is to run it and report it. Writing the page by hand is not part of the job.

**2. Let the checks finish.** Nothing is written until these pass:

- No new numbers: every printed number is a figures row, and the page carries the row id.
- No draft wording.
- The assumed time zone is named when there is no plant profile.
- The safety label, the lockout trigger and the four-sentence cap on the machine decision hold.
- The decisions are in the required order.
- The Month view on the last day equals the full page's month.
- The Provisional label shows in every view that a normalization touched.

**3. Report the outcome.** A failure of any one check means no page. Claude's reply then says that the short page was not written and gives the reason.

When the checks pass, the page identifies itself at both ends. Its header shows the site, the production day and the time of generation, with the line "Generated from the morning-plant-pulse run of <date>. Read-only, nothing written to any system." Its footer tells the reader where the figures live, gives row counts, and carries the placement line.